Keep-alive requests are extra calls that refresh Claude's 5-minute prompt cache before it expires. On Claude Opus 5.5 and Claude Sonnet 5.5 they are the choice over the 1-hour duration when only 1 or 2 gaps in 20 fall between 5 minutes and an hour and none lasts beyond about half an hour. At default effort, Anthropic measured savings of 8% to 13% on Opus 5.5 and 8% to 16% on Sonnet 5.5. Those figures came from keep-alive requests sent with `max_tokens: 1`.